After changing his code to reuse a long set of instructions, a data analyst at a retail chain wants proof that it worked. So far he has been timing calls to Claude on Vertex AI with a stopwatch.

The response itself reports what prompt caching did. Prompt caching writes marked content to a cache on the first request and reads it on later ones, and the usage field of each response shows which happened:

- `cache_creation_input_tokens` appears on the first request with cacheable content and shows how many tokens Claude wrote to the cache.
- `cache_read_input_tokens` appears instead on subsequent requests with identical content.

The analyst can send the same request twice in quick succession and print the usage field both times. A request that mixes cached and new content may show both reads and writes.